**The limits of `agent.message` in async sessions**

`agent.message` events carry text from the agent in Claude Managed Agents (beta), such as a drafted release note or the outcome of a deploy. In a session with async tools, where the agent makes tool calls from short scripts and keeps working while they run, the event isn't guaranteed for everything the agent writes. Review any client logic that expects one for all of the agent's text, and remove that dependency.